Hyphens in one place and an underscore in the other: that contrast is easy to get wrong when asking the Claude API to summarize old context automatically. The Python request needs two identifiers for the same date.

```python
BETA = "compact-2026-01-12"   # hyphens
EDIT = "compact_20260112"     # underscore, unbroken date

response = client.beta.messages.create(
    model="claude-opus-5-6",
    max_tokens=16000,
    betas=[BETA],
    context_management={"edits": [{"type": EDIT}]},
    messages=messages,
)
```

The hyphenated string is the beta flag and the other is the edit type. Supplying both through `client.beta.messages.create` turns on compaction, a beta feature of Opus 4.6+, Sonnet 4.6+ and Fable / Mythos 5/5.1/5.2.